# When no error response arrives: network failures across the Claude API SDKs

Some Claude API calls fail without an error response from the server. Three cases fall in this group: the connection fails, the client times out (the SDK stops waiting), or the connection drops in the middle of a stream. The Anthropic SDKs group these cases differently.

Java merges all three into `AnthropicIoException`. This class is separate from `AnthropicServiceException`, which covers error responses and stream error events, and from `SseException`, which covers stream error events alone. `AnthropicException` catches everything named here.

Ruby also gathers the three under one class, `APIConnectionError`, and adds `APITimeoutError` for code that wants client timeouts by themselves. Error responses and stream error events go to `APIStatusError`, and `APIError` spans both groups.

Go identifies network failures by elimination. If `err` is not `nil` and `errors.As()` cannot fill a `*anthropic.Error` variable from it, the failure is a connection failure, a client timeout or a mid-stream drop. For a stream, the test `errors.As(stream.Err(), &apierr)` succeeds when the stream carried an error event.

Rust separates the cases by kind and by timing. A failed call returns `CallError::Timeout(error)` or `CallError::Connection(error)`. The same problems in mid-stream appear as `StreamError::Timeout(error)` and `StreamError::Connection(error)`, next to `StreamError::Event(error)` for an error event.

PHP needs the most care. `APIConnectionException` covers a client timeout and a connection failure before a response arrives, but no SDK class covers a dropped stream. The HTTP client may throw its own exception (with Guzzle 7, a connection reset raises `\RuntimeException`), or nothing may be thrown. If the server closes the connection in mid-stream, the stream simply ends, and the sign of trouble is the absence of a `message_stop` event.